The executor-plus-advisor architecture gives the task to one model, the executor, and lets it consult a stronger model, the advisor. Its value depends on how often those consults happen, because once they fire on most tasks, running the stronger model directly is cheaper. Anthropic saw this on August 30, 2026, on the Chartography chart-reading benchmark in Claude Managed Agents. A low-effort Claude Opus 5 executor advised by Claude Fable 5.1 scored 65.0, and Claude Fable 5.1 alone at `medium` effort scored 67.5. That gap is within run-to-run noise, and the pairing cost about 1.8 times as much per task.